Platform, not model, is the thing to check when planning an agent that reads webpages or PDFs with Claude's web fetch tool. On Microsoft Foundry, the only API listed for web fetch is the Messages API. On Claude Models on Google Cloud (Anthropic managed), Claude Platform on AWS and the Claude API, a second option exists for all models, in which fetching is part of the agent toolset and `max_uses`, `citations` and `cache_control` are unavailable. That second option is Managed Agents.